Headstart, an AI-native software development company, operates on a flat-fee model rather than hourly billing. According to Anthropic's case study on Headstart, the speed it gains from Claude is what allows this, and the arrangement passes the efficiency gains on to clients. The case study says Headstart quotes timelines 10x faster than industry standard and consistently delivers.